**When policy blocks a user's `allowRead` for saved logins**

Users keep sandboxed access to saved SSH and cloud logins by adding folders to `sandbox.filesystem.allowRead`, but a policy can block that. The Claude Desktop release of 2026-12-15, v19.28495.1, offered administrators a remedy in Claude Code's managed settings, with two companion steps. For Windows users of WSL sessions, machine policy needs `disableWslSessions` set to `false`. When no managed setting existed before, and only then, this line preserves Desktop's policy:

```json
"parentSettingsBehavior": "merge"
```

The remedy itself is the value `"none"` for `sandbox.credentials.preset`.